**What are my options for carving up eval data when hill-climbing a Claude app, and which fits when?**

Hill-climbing is the loop of running an eval, reading failures, changing the app and re-running. It has three data structures:

- **Train/test** is the default. Train transcripts are read to propose changes, and test stays unread.
- **No split** suits a small set, or a cross-case metric such as pairwise ordering or ranking, which fragments inside a slice. Its scores are only directional.
- **Train/validation/test** is optional, for large sets of roughly 150 or more cases, when you want a final number untouched by round selection. For most evals the extra bookkeeping isn't worth it.

Choose the lightest structure that gives a held-out number you can trust.